**Signature of `type_` and the approval it requires**

`type_`, spelled with a trailing underscore, implements the computer use `type` tool in a TypeScript subclass of the beta class `BetaAbstractComputerToolset20260801`. It takes a `BetaToolsetCallContext` and a `BetaComputerTypeInput`, enters `input.text`, and resolves to nothing. Implementing `type`, `key` or `hold_key` obliges you to pass a `confirm` callback. Without one the constructor raises a configuration error, unless `configs` turns those tools off. `this.display` is your desktop wrapper.

```typescript
protected override async type_(
  ctx: BetaToolsetCallContext,
  input: BetaComputerTypeInput
): Promise<void> {
  await this.display.type(input.text);
}
```